"Resume" is a button in a tabletop role-playing companion that keeps month-long campaigns in one conversation with Claude. Players report that the button sometimes does nothing after a scene is cut off.

The app uses Resumable Messages (beta, header `resumption-2026-10-08`) and assumes that every stop brings a resumption token, the value needed to continue the turn. The Claude API withholds the token in several cases. A compaction request never gets one. Neither does a response whose resuming request wouldn't fit in the context window or the request size limit, which matters for a very long campaign. A short response might also lack a token, and other conditions can prevent one, so no prediction in the app's code is complete.

The app should check each `max_tokens`, `server_timeout` or `pause_turn` stop for a `resumption` field of type `unavailable` in `stop_details` before offering the button.